**Three tested outcomes of the AGENTS.md fallback**

When only `AGENTS.md` is present, it should become a project instruction file, named in a single debug-log line while the transcript shows nothing. When the project has its own `CLAUDE.md`, Claude Code's engine should handle it with no directory walk by the plugin. When the walk for files fails, the context should stay exactly as handed over. These three outcomes of the default mode, `claude-md-or-agents-md`, are verified in `tests/register.test.ts` of Claude Code's agents-md mod.